Claude Code, in the terminal and in VS Code, can take settings from three places in a Claude Desktop third-party (3P) organization. From lowest to highest priority:

1. The developer's own settings files.
2. Enterprise Admin Console settings, which arrive when the developer signs in to the organization.
3. The computer's managed settings, meaning Claude Code settings that an administrator deploys to that computer.

The developer's files can't override console settings. Managed settings on the computer rank above the console and make Claude Code ignore it completely unless they name the organization.